**Server-side fallback doesn't improve availability**

Server-side fallback (Claude Messages API, beta `server-side-fallback-2026-07-01`) deals with requests that a safety classifier declines. It does nothing for capacity or outage problems. Three failures on the first model pass straight through to the app:

- a rate limit
- an overload
- a server error

In each case the error arrives the same way as it would without `fallbacks`, and the API tries no fallback model.